A blind beta tester of a mobile grocery-list app reports that the phone's spoken interface announces an image and then reads the AI login label, as if there were two controls. The screen is native, and the developer had given the icon its own description out of habit.

The icon should be silent. A Claude button built without HTML, such as one in a mobile or desktop app, hides its logo (`claude-logo.svg`) from screen readers, because the button's words, such as "Continue with Claude", already name it. The web version does the same with `aria-hidden="true"` on its logo:

```html
<svg xmlns="http://www.w3.org/2000/svg" viewBox="0 0 24 24" width="20" height="20" aria-hidden="true">
```

The developer drops the description and hides the logo in the native button too. Claude buttons are part of Claude Platform OAuth, a prerelease Beta Service that might not be suitable for production use.